Mei coaches public speakers over video calls, and her developer is writing a Linux tool that captures the picture from each session. She asks whether the tool can produce both small previews and sharp full-size footage.

The Zoom Meeting SDK on Linux lets the app choose the raw video resolution through `setRawDataResolution`, a method of the `IZoomSDKRenderer` interface. The Meeting SDK Linux reference in the partner-built Zoom plugin (anthropics/knowledge-work-plugins) lists five values, called on an object it names `videoHelper`:

```cpp
videoHelper->setRawDataResolution(ZoomSDKResolution_90P);
videoHelper->setRawDataResolution(ZoomSDKResolution_180P);
videoHelper->setRawDataResolution(ZoomSDKResolution_360P);
videoHelper->setRawDataResolution(ZoomSDKResolution_720P);
videoHelper->setRawDataResolution(ZoomSDKResolution_1080P);
```

The range runs from 90P at the low end, through 180P, 360P and 720P, up to 1080P. For review footage Mei's developer could pass `ZoomSDKResolution_1080P`, and for previews `ZoomSDKResolution_90P`.